The Claude for Small Business plugin's skills instruct Claude to get approval before it sends, posts or pays. Those instructions are not the only control. The user's permission settings, and what each tool is allowed to do, also decide when Claude has to stop and ask. Some settings let Claude go ahead without asking, and one of them may be the default. For anything involving money or customers, check both the permission settings and the tool allowances, set Claude to ask first, and read each action before approving it.